**clinical-note-extract: a FHIR export with no model call**

In the clinical-note-extract skill (Anthropic's anthropics/healthcare repository), the optional FHIR export is "a deterministic transform over the validated records — no model call." It runs after extraction and validation are complete. The skill classifies each finding on three assertion axes: `presence` (present, absent or possible), `temporality` (current, historical or hypothetical) and `experiencer` (patient, family_member or other). According to the skill, these axes map directly onto FHIR, so the conversion follows a fixed mapping table.